To understand the patterns a codebase already uses, the Feature Dev plugin from the Claude marketplace follows the paths that execution takes and maps the layers of the architecture. That tracing and mapping is assigned to a dedicated agent, which the plugin names code-explorer. It works alongside two other agents, code-architect and code-reviewer.